**You can't find the retention value: what to write down**

Write down `0` when the usual workspace retention value can't be found during a self-hosted Claude Managed Agents database restore. The exception is being sure that nobody ever set one. Finding a `0` calls for a check as well: if it was set temporarily for a pause, a rollback, or a restore, record the earlier value. In a rollback, distrust the old release's files, which may lack the setting or be outdated, and consult the newer `.env` or, per sandbox chart release:

```
helm get values <release> --namespace <namespace>
```